**Tax Season Organizer: the USD 600 threshold**

For year-end 1099 prep under US federal tax rules, Anthropic's `tax-season-organizer` skill (small-business plugin) sorts payees using a USD 600 threshold. Any payee paid USD 600 or more for services, such as a contractor, freelancer or consultant, is flagged for a 1099-NEC. Any payee paid USD 600 or more for rent, attorney fees, or prizes and awards is flagged for a 1099-MISC. Payees paid USD 400 to USD 599 get a near-threshold alert, since the accountant may want to verify them.